A newly hired associate general counsel at a hospital group opens his first portfolio summary and wonders why the serious cases are named while the moderate ones appear as a bare number.

That layout comes from the rollup template of `/portfolio-status`, a skill in the litigation-legal plugin of Anthropic's claude-for-legal repository. Its "By risk" table lists Critical and High matters by slug, the short identifier of each matter. Medium and Low rows show a count only. To see the medium matters, he runs:

```
/portfolio-status --risk=medium
```

The deadlines table follows a fixed grouping too: within 14 days, 15–30 days and 31–60 days, each entry written as slug, deadline and a brief note. A matter whose `next_deadline` has already passed is flagged separately, under "Anomalies & flags" further down, so he should check that list as well as the deadline table.